**Q: I'm new to building apps that run inside Zoom, and I just installed the Zoom plugin for Claude. Does it have anything on the problems people usually run into?**

Yes. The partner-built Zoom plugin, in Anthropic's `anthropics/knowledge-work-plugins` GitHub repository, has a Zoom Apps SDK skill that includes a troubleshooting file titled "Forum-Derived Top Questions (Zoom Apps)". It is a checklist of the most common forum questions about the Zoom Apps SDK, and its path is:

```
partner-built/zoom-plugin/skills/zoom-apps-sdk/troubleshooting/forum-top-questions.md
```

The checklist opens with routing questions to ask first. It then covers three recurring topics: an app that won't load or shows a blank panel, the "zoomSdk redeclaration" failure that occurs when the SDK comes from the CDN, and confusion about authentication.